**`sensitivityLabels` and folder operations**

The `sensitivityLabels` list tells Claude Desktop's local Microsoft 365 connector which Microsoft Purview labels to block, and the connector normally checks an item's label before giving it to Claude or changing it. Folder operations are an exception. When Claude moves, copies, or deletes a folder through the connector, the files inside that folder aren't checked against the list.